Demo mode in `prior-auth-review-skill`, part of Anthropic's anthropics/healthcare repository, is triggered by a combination of two values in the sample files: the demo NPI `1234567890` and the sample member ID `1EG4-TE5-MK72`. In this mode the skill skips the NPI MCP lookup, which normally verifies the provider, for that specific provider only. ICD-10 validation and the CMS Coverage policy search execute normally.